Every signed event that reaches Noor's receiver fails its authenticity check, although she has the right secret. Her web framework parses the JSON first, and she turns the object back into text before hashing it.

Re-serializing is the bug. Under the MCP Events extension (SEP-3415, created 2026-10-05, status Final), receivers MUST compute the webhook HMAC over the raw HTTP body bytes exactly as received, never over a re-serialized JSON object. The signature is:

```
HMAC-SHA256(secret, webhook-id + "." + webhook-timestamp + "." + body)
```

The result is base64-encoded, given a `v1,` prefix, and sent in the `webhook-signature` header. `webhook-id` and `webhook-timestamp` are the delivery's header values, and the string they form ahead of the body is UTF-8. Noor should also check the key: `secret` means the base64-decoded bytes of the value after the `whsec_` prefix, not the full secret string.